A user with no delegation-of-authority document to upload can come out of setup for Anthropic's Corporate Counsel Plugin with a shareable one. Claude is instructed to propose turning the escalation and authority answers into a standalone note, described as "Same content I just captured, in a format you can circulate." The offer applies only when no delegation of authority was uploaded, and it closes Part 1 of the corporate-legal cold-start interview skill in anthropics/claude-for-legal.